**Learning when another Claude Code session goes idle**

One Claude Code session may need to know when a second session on the same computer next becomes idle, without checking on it repeatedly. The first session can request a single notice, which the other session sends once at that moment. Nothing is sent unless it is requested. On macOS and Linux, Claude Code 2.1.236 (August 19, 2026) made this possible by adding `notify_when_idle` to cross-session `SendMessage`.